A research manager spends her mornings slicing projects into small, precise instructions for an AI agent. She asks whether that changes once an agent can keep working much longer.

Rakuten's Yusuke Kaji said it did. In Anthropic's Q&A on Claude Managed Agents, he recalled that Rakuten previously had to break work into well-defined chunks for an agent to execute. With agents able to work for hours, the team shared the objective or end state it wanted, and the agent decided which tasks should be done. Kaji called this the biggest change and summed it up as "we delegate goals, not tasks." The benefit he named was that Rakuten could validate more hypotheses without investing as much cost and time.